The cold-start interview in Anthropic's employment-legal plugin (claude-for-legal repository) walks through hiring and termination questions when the user uploads no templates. On hiring, it asks when legal sees an offer (every offer, only exec offers, only those with restrictive covenants, or never) and what the standard offer letter contains. On termination, it asks when legal is involved (every termination, performance cases only, or only RIFs, meaning reductions in force), whether standard severance is a formula, discretionary or none, and whether a release is always required or only above a certain severance amount.